**Which Agent Platform endpoint configures the bucket and encryption key for EFS?**

You won't make that call on Agent Platform. For Enterprise Frontier Safeguards (EFS) on Google Cloud's Agent Platform, the tool is the data controls API, and you call it on the Claude API. It sets two things for a Google Cloud project: the Cloud Storage buckets, which hold encrypted copies of the prompts and responses that EFS covers, and Cloud KMS keys, which are optional. Both the data controls API and EFS are in beta. The full steps are in the setup guide that your Anthropic account team provides.